Writing the onboarding checklist for a landscaping-quote generator, the lead developer needs a line that tells new admins how to set up the terminal tool for managing the company's Claude Console organization. One admin runs Ubuntu, and another keeps everything on her Mac in Homebrew.

The tool is the `ant` CLI, whose latest version is required to sign in with the `org:admin` scope, the scope that lets a token manage the whole organization. A single curl command installs it on macOS, Linux or Windows Subsystem for Linux (WSL), so it covers the Ubuntu machine:

```bash
curl -fsSL https://platform.claude.com/install/ant.sh | sh
```

The Mac user can run that same command or use Homebrew, which is the macOS option:

```bash
brew install anthropics/tap/ant
```

Either method installs the latest version, so the checklist can list both and let each admin pick the one that matches the machine.